**Q: What does False in the Safety Check column mean on a TRES Asset Roll Forward export, and what else gets summarized?**

A: In the `raw_data` tab of the TRES Finance Asset Roll Forward report (`ASSET_ROLL_FORWARD`), False means Opening + Inflows - Outflows - Fees does not equal Closing. The playbook in the TRES Finance plugin's `tres-report-analyzer` skill has Claude count True versus False and report the total rows, the pass rate and the failing rows, each with its asset, wallet and gap amount. Claude also lists the top 5 assets by absolute inflow volume and the top 5 by absolute outflow volume, checks for rows where Internal Transfers (T) is significant, and reports total internal transfer volume.